**My understanding is that Humach's mAI Pilot builds knowledge bases from each client's own content and also analyzes data. Have I got that right?**

You have. Three functions in Humach's mAI Pilot platform, powered by Claude in Amazon Bedrock, do this work. Custom Language Models (CLMs) process and index client-specific content, creating tailored knowledge bases for both digital and human agents. Sentiment Analysis examines customer interactions for insights on sentiment and satisfaction. Content Classification categorizes and organizes large volumes of customer and business data so that it is easy to retrieve and analyze.